A help-desk bot that rebuilds conversations from its database begins failing with this message from the Claude API: "tool_use ids were found without tool_result blocks immediately after". The tools ran fine, so the developer does not know where to look.

This error is a cue to check how the tool results are formatted in the message history. A `tool_use` block is Claude's request to run a tool, and a `tool_result` block is the answer. He can inspect the rebuilt history for these points:

- The user message with results directly follows the assistant message with the calls, with nothing in between.
- Every `tool_use` block has one `tool_result`, including calls that failed.
- Each `tool_use_id` equals the `id` of the call it answers.
- The `tool_result` blocks come before any text in the content array.